An industry analyst tracking AI in security wants two things for his briefing: which companies were still preparing products on Anthropic's model, and what the announced products have in common.

Anthropic's article of May 21, 2026, "How our partners are putting Opus to work for cybersecurity," covers both. It said BCG, Infosys, and SentinelOne were also building defensive cyber offerings on Claude Opus, and that Anthropic would share more on each as they became available. His briefing should list those three as in progress at that date.

On the common ground, Anthropic said every offering it described runs on the same underlying Opus capability, which has three parts: reasoning about code, understanding which exposures translate into real-world risk, and sustaining long agentic workflows.